**Role permissions endpoint in the Compliance API: does it return a bare JSON array?**

No. In the documented example of a 200 response from the Claude Compliance API's List Compliance Role Permissions endpoint, the body is an object with three top-level fields, and the array is only one of them:

```json
{
  "data": [
    {
      "action": "claude_code",
      "resource_id": "a1b2c3d4-e5f6-4789-a012-3456789abcde",
      "resource_type": "organization"
    }
  ],
  "has_more": true,
  "next_page": "cGFnZV90b2tlbl9leGFtcGxlXzE3MzQ1Njc4OTA="
}
```

The permission objects live under `data`. Beside that array sit `has_more`, a boolean that is `true` in this sample, and `next_page`, a token given as a string. A parser should read the permissions from `data` rather than treat the whole body as a list.